While Claude runs a slow test suite for her, Nadia realizes that she named the wrong config file in her request. The tests themselves are fine and she would like them to finish. Last week was different: Claude began editing a directory she never meant to include, and she wanted it to halt at once.

The Code tab in Claude Desktop handles both moments. Claude reads project files, makes changes, and runs commands based on the permission mode, and Nadia can redirect it at any point. Clicking the stop button interrupts immediately, which suits the wrong-directory case. For today's slip, she types the correction and presses **Enter**, which sends it without stopping the running action. Claude reads it as soon as the current action completes and adjusts before its next step.